**Q: Does Anthropic have a plan that covers a whole university, or is Claude only sold to individuals?**

Anthropic has a plan for whole institutions, called Claude for higher education. Anthropic describes it as "a comprehensive university-wide plan for institutions," and it covers three groups: students, faculty, and staff. A college or university that wants it is directed to contact Anthropic's Education team. Anthropic says Claude helps universities and colleges in three areas: advancing research, supporting teaching and learning, and running operations and student support systems more effectively.